Three spaces wipe the Claude Tag instructions of a Slack channel or workspace, yet the same three spaces earn a `400` when sent for a Bundle. A Bundle's text must be empty or contain something visible, except when it matches what is already stored. The request with this stricter rule is Update Bundle in the Claude Tag API (beta, limited to Claude Enterprise organizations), where an empty string in `instructions` does the clearing.